The density rules of `k12-lesson-differentiation`, a skill in Anthropic's k12-teacher-skills repository, are hard requirements for every document the skill produces. A paragraph may hold at most 3 sentences, and a longer one has to be split, turned into a list, or laid out with its parallel items side by side. Bullets are fragments carrying one idea each in about 15 words or fewer, and they never chain clauses with semicolons. The skill's stated reason is that teachers consistently flag dense walls of text.